**Q: I'd like to build my Confluence integration entirely on v2. How do I search there, and if I can't, will older search results even line up with v2 IDs?**

Confluence Cloud has no v2 search. CQL, the query syntax for Confluence search, lives only in the v1 API, so searching means calling a v1 endpoint such as `GET /rest/api/content/search` with its required `cql` parameter.

The IDs do line up. The confluence-api skill's reference in Anthropic's claude-tag-plugins repository says v1 search can be mixed freely with v2 reads, because both return the same numeric IDs. You can search with a query like this:

```
type = page AND space = ENG AND label = "howto"
```

Then fetch each matching page by its ID with `GET /api/v2/pages/{id}`.